# A conversation about defaults that add fields to model calls

Two engineers were reviewing their self-hosted Claude Managed Agents server before putting a proxy in front of it.

**Mira:** We never set `inference.provider`. Where are the calls going?

**Tom:** To `anthropic`, the default. `CMA_INFERENCE__PROVIDER` is its environment variable, and we could also choose `bedrock`, `vertex`, `foundry`, or `gateway`.

**Mira:** The proxy goes in `ANTHROPIC_BASE_URL`. What will it see that it may not recognize?

**Tom:** One thing is the request for server-side fallback. `inference.model_fallback` (`CMA_INFERENCE__MODEL_FALLBACK`) is `true` by default and exists only for `anthropic`. Calls then include a `fallbacks` field and the header `anthropic-beta: server-side-fallback-2026-07-01`. If the proxy objects with a `400` or a `422`, the server repeats the call without them.

**Mira:** What else?

**Tom:** The `thinking.block_binding` field and the `thinking-binding-controls-2026-08-01` beta. `inference.thinking_binding` (`CMA_INFERENCE__THINKING_BINDING`) controls them, so that earlier thinking goes back with each call and the model keeps its reasoning. It's available on `anthropic` and `bedrock`, where it defaults to `true`, and on `gateway` with `format: anthropic-messages`, where it defaults to `false`.

**Mira:** I could switch it off now to be safe.

**Tom:** That has a cost you won't see in any error. When the setting is off or unavailable, models that omit thinking text by default lose their earlier reasoning silently. Turn it off if turns fail because the provider or a model gateway refuses the field or the beta. Some refusals never fail a turn, because the server resends the call without both.

**Mira:** And if we adopt the `gateway` provider later?

**Tom:** Turn it on there if the gateway forwards the field and the beta.